**An undefined value in `availableDisplayModes`**

`availableDisplayModes` is the list of display modes that an MCP App view supports in Claude, passed by the view's script in the second argument of the MCP Apps SDK `App` constructor. It must hold only values that the SDK defines: `inline`, `fullscreen`, and `pip`. With any other value, such as `sidebar`, `ui/initialize` fails with an invalid params error. `app.connect()` then rejects, and the view, the rendered instance of the app's UI, doesn't start.

```js
// Invalid: the view doesn't start
{ availableDisplayModes: ["inline", "sidebar"] }
```